A regional sales manager runs a team that keeps its leads in Pipedrive, while a second office under her still uses Close. She wants to know whether Claude can act on the deals in both systems or whether she would need a separate tool for each.

Zapier for Sales, a plugin listed on the Claude marketplace, covers both. It works leads and deals in seven systems: Follow Up Boss, Pipedrive, Salesforce, HubSpot, Close, Zoho CRM and LeadConnector. The plugin reaches these customer relationship management (CRM) systems through Zapier. Since Pipedrive and Close both appear among the seven, one plugin suits the two offices. To get it, she opens the Zapier for Sales listing on claude.com and chooses "Add to Claude".